An architect wants to walk a client through floor plans on her screen during a call held in her firm's own web portal. She uses Safari on a Mac, while her colleagues use other browsers, and she asks the firm's developer whether presenting will work for everyone.

The portal is built with the Zoom Video SDK for Web. The developer checks the Video SDK web reference in the partner-built Zoom plugin (anthropics/knowledge-work-plugins), which lists screen sharing as supported on Chrome 80+, Firefox 75+ and Edge 80+. Safari is treated differently. Its table entry reads 15+ and carries a warning mark, and the Safari notes below the table say that screen sharing requires macOS 15+.

He tells her to check both her Safari version and her macOS version against those figures. Colleagues on Chrome, Firefox or Edge need only meet the versions listed for their browsers.